**`"log_only"` or `"disabled"`: which one do I want?**

*Both seem to keep memories from being deleted on my self-hosted Managed Agents worker. What separates them?*

They serve different goals. On an `EnvironmentWorker` for self-hosted Claude Managed Agents (beta), `memory_sync_deletions` controls whether files the agent deletes locally are also removed from the memory store.

Choose `"log_only"` when you are evaluating automatic deletion. It performs the same checks as the default `"enabled"` mode, then only logs what it would have deleted, so you can review your workers' behavior before you trust `"enabled"`.

Choose `"disabled"` when the worker should never delete anything from the store.

```python
memory_sync_deletions="log_only"
```

That is the Python spelling. TypeScript calls the option `memorySyncDeletions`, and Go calls it `MemorySyncDeletions`.